**The pptx skill's editing workflow**

The pptx skill in Anthropic's `anthropics/skills` repository edits an existing deck by unpacking it, changing the XML and zipping it again.

```bash
python3 -c "import sys,zipfile; zipfile.ZipFile(sys.argv[1]).extractall('unpacked')" deck.pptx
python scripts/add_slide.py unpacked/ slide2.xml --after slide2.xml
# reorder / delete slides = edit <p:sldIdLst> in ppt/presentation.xml
python scripts/clean.py unpacked/
# edit slide content in ppt/slides/slideN.xml
(cd unpacked && rm -f ../out.pptx && zip -XrDy ../out.pptx .)
python scripts/office/validate.py out.pptx --original deck.pptx
```

`add_slide.py` duplicates a slide, and `clean.py` removes orphaned slides, media and rels after deletions. Zip from inside the directory, and remove the old output first or deleted parts survive.